**`usage.list_cost`, not the previous cap, anchors a budget increase**

`usage.list_cost` reports what a Claude Managed Agents (beta) session has consumed at list rates, in whole cents, and it is the figure to build a new cap from when the session is paused at its budget. The old `max_list_cost` is a poor base because the session usually stops a fraction past it. The new cap should also sit a cent or more above `usage.list_cost`: the reported number is rounded and can be slightly lower than the exact consumed cost that the update check compares against.